Joining a moving company's small engineering team, a developer notices that the existing quote generator passes everything to Claude in one array, while a colleague's streaming prototype spells out each argument by name. He wonders which style is correct.

Both belong to the Anthropic PHP SDK, at different versions. Releases up to v0.4.0 took all arguments in a single `$params` array. Streaming code with named arguments such as `model:`, `maxTokens:` and `messages:` needs v0.5.0 or later:

```php
$stream = $client->messages->createStream(
    model: 'claude-opus-5-6',
    maxTokens: 64000,
    messages: [
        ['role' => 'user', 'content' => 'Explain this moving quote in plain words'],
    ],
);
```

Run against v0.4.0 or earlier, this call throws `Unknown named parameter $model`. Before merging the prototype, the team upgrades with `composer require "anthropic-ai/sdk"`.